**Visible reasoning is not evidence of a better answer**

Reasoning text in a Claude response on Amazon Bedrock shows that thinking happened, but not that it improved the result. Since the developer pays for each token of that reasoning, the improvement has to be demonstrated by comparing against answers generated without thinking, and evaluations supply that comparison. The habit that follows applies whenever extended thinking is switched on for a new task: inspect the reasoning content of several representative requests, then run the evaluations again before keeping it on.